Mei works on a Claude Code session from the desktop app rather than a terminal. She wants to switch which model advises Claude, and she has just edited a plugin that she wants reloaded. She assumes both jobs need an interactive terminal.

As of Claude Code 2.1.260 (September 3, 2026), they don't. That release added a text form of `/advisor` for the desktop app, Remote Control and other headless sessions, which are those run with `-p` or through the Agent SDK. The three forms were:

```
/advisor
/advisor <model>
/advisor off
```

Mei types `/advisor` followed by a model to choose one, or `/advisor off` to turn it off.

The same release added `/reload-plugins` to headless sessions, so that it appears in the command lists of Claude Code Desktop and the SDK. She can pick it from that list after changing her plugin.